**Inference location is independent of your bucket**

Where Claude model inference runs, and where Anthropic processes your data, stay the same whichever location you pick for your own bucket. With Enterprise Frontier Safeguards (beta), customer-owned storage places a workspace's Sealed Safety Data in your cloud account. If the question is where your cloud provider keeps those objects, the setting that decides it is the bucket's region, for example `us-east5` on Google Cloud Storage.